`io.modelcontextprotocol/skills` is the identifier of the official Skills extension for the Model Context Protocol (MCP). The extension concerns agent skills, which are rich, structured instructions for agent workflows. Its maintainer is the Skills Over MCP Working Group, and its home is the GitHub repository modelcontextprotocol/ext-skills, at https://github.com/modelcontextprotocol/ext-skills.